An intake coordinator at a health plan works through a queue of requests all afternoon. After each one he wants a quick recap and a way to move straight to the next case.

The prior-auth-review-skill in Anthropic's anthropics/healthcare repository closes every prior authorization (PA) review with a final summary built for that moment. Claude displays a concise completion message with the request details: ID, member, service and decision outcome. If the request was approved, the message also shows the authorization number and validity dates. It lists the files generated, meaning the waypoint files and the notification, and gives next steps based on the decision type.

Claude then offers three choices: view the decision letter, start a new PA review, or exit. The coordinator picks the second and carries on with his queue.